Cloud threads in a Claude Code project don't apply three kinds of content from a repository's `.claude/settings.json`, the shared project settings file: permission rules, hooks, and `env` values. This holds whatever the number of repositories in the project, so a project with just one repository is treated the same way as a project with several. Committing a hook or a permission rule to that file has no effect inside these threads.